Luis, a support team supervisor on an Enterprise plan, suspects that only one skill in his organization's ticket-handling Claude plugin gets any use. He also wonders how often he runs it himself. He has been tallying this by memory.

On Team and Enterprise plans, the plugin's page gives run counts. **Activity** is the number of runs in the last 30 days. **You** is his own number of runs over the last 90 days, and it shows up when he opens the plugin from his own list at claude.ai/customize/plugins/yours. The two windows differ, so the figures aren't directly comparable.

For the per-skill question, he checks whether the page has a **Skills** tab. Where it does, that tab lists runs in the last 30 days for each skill.